The accounts staff at a building-supplies wholesaler ask their in-house developer, Kwame, for a change: overdue invoices should stand out in a different color, and certain fields should be greyed out or hidden depending on the record. The application runs on DevExpress XAF (eXpressApp Framework).

In the Dx Xaf plugin from the Claude marketplace, the matching skill is `devexpress-xaf-appearance`. It covers XAF's Conditional Appearance module, which handles dynamic UI styling. The skill includes `AppearanceAttribute`, which controls five things on UI elements: `FontColor`, `BackColor`, `FontStyle`, `Enabled`, and `Visibility`. It also covers `AppearanceItemType`.

Kwame's request lines up with those properties. Highlighting an invoice is a matter of `FontColor`, `BackColor` or `FontStyle`; greying out a field is `Enabled`; hiding one is `Visibility`.